**Invites resource (Claude API organization endpoints)**

The Invites resource in Anthropic's Claude API groups four operations for handling invitations to join an organization. Create Invite and List Invites share the collection path, while Get Invite and Delete Invite use a path that ends in the invite's ID. The HTTP method tells the two operations on each path apart.

```
POST   /v1/organizations/invites               Create Invite
GET    /v1/organizations/invites               List Invites
GET    /v1/organizations/invites/{invite_id}   Get Invite
DELETE /v1/organizations/invites/{invite_id}   Delete Invite
```